ZDR, short for zero data retention, is something Claude's thinking feature is eligible for on Claude Platform. The eligibility comes with a caveat: restrictions apply to Covered Models. Thinking, the work Claude does before it answers, also has stable status as a feature.